# Reading the URL Paths of the Plugins API

The 18 endpoints of the Plugins API, which Claude Enterprise organizations use to manage plugins, are easier to remember as two path families than as a flat list.

The first family starts at `/v1/organizations/plugins` and holds 13 endpoints: five for plugins, four for plugin versions, three for installation settings and one for shares. At the root, `POST` uploads a new plugin. One level down, `/v1/organizations/plugins/{plugin_id}` addresses a single plugin. `GET` looks it up, `DELETE` deletes it, and `POST` chooses the version members are served, which is how a rollback or a promotion is done.

Adding `/versions` moves to the plugin's history. `GET /v1/organizations/plugins/{plugin_id}/versions` lists past versions, and `POST` to the same path uploads another one. Appending `/{version}` looks up one version, and appending `/{version}/content` downloads that version's files for review. The two `POST` calls under a plugin ID are easy to confuse: the path ending in `/versions` adds a version, and the shorter path selects among versions.

The second family starts at `/v1/organizations/plugin_marketplaces` and holds the remaining five endpoints. Two of them check marketplace content before it is connected: `POST /v1/organizations/plugin_marketplaces/validate_repository` and `POST /v1/organizations/plugin_marketplaces/validate_archive`. The pattern from the first family does not carry over, because this family has no `POST` at its root and no `DELETE` anywhere. Creating a marketplace, connecting it to a repository and deleting it are all done in claude.ai.